Participant consent is required in the Zoom Video SDK for Web when individual recording is enabled. An app learns about it through three states: 'Ask' when the host requests that the user accept, 'Accept' when a user agreed, and 'Decline' when a user refused. A `userId` comes along with the `state` in the payload.

```javascript
client.on('individual-recording-change', (payload) => {
  const { state, userId } = payload;
});
```

The Zoom plugin's cloud recording guide handles these states in a listener for `individual-recording-change`, opening a consent dialog on 'Ask'.